**The `mcp__github__` tool prefix**

`mcp__github__` begins the name of each tool that a Python Claude Agent SDK agent gets from the MCP (Model Context Protocol) server configured under the key `github` in the Claude Cookbook notebook "The observability agent" (September 12, 2025). Its runs with `claude-opus-5-5` show `mcp__github__search_repositories`, `mcp__github__list_commits`, `mcp__github__get_commit`, `mcp__github__get_file_contents`, `mcp__github__list_pull_requests`, `mcp__github__pull_request_read` and `mcp__github__search_issues`. In `ClaudeAgentOptions`, the notebook refers to the server itself with the shorter form:

```python
allowed_tools=["mcp__github"]
```